**Can I close the MCP session once the tools are converted?**

*After I've turned my MCP server's tools into Claude tools in Go, I assumed the connection had done its job. I was going to close it before starting the run.*

Leave it open. When MCP server tools are used in the Anthropic Go SDK's beta tool runner (the helper that automates the tool use loop), the MCP session must stay open until the runner is done. The conversion call, `mcp.NewBetaTool(mcpTool, session)`, receives the session along with the tool.

One way to handle this is to defer the close right after connecting:

```go
session, err := mcpClient.Connect(ctx, &mcpsdk.CommandTransport{Command: exec.Command("mcp-server")}, nil)
if err != nil { log.Fatal(err) }
defer session.Close() // keep it open until the runner is done
```

Because `defer` fires when the enclosing function returns, make sure the runner finishes before that function does.